**The Omnicasa plugin for Claude: what it is and what it contains**

Omnicasa is a real estate CRM, a system in which agents keep their properties, contacts and appointments. A plugin of the same name is listed in the Claude marketplace. According to its listing, the plugin lets people work with their Omnicasa real estate data inside Claude, and it names five kinds of data: the agenda, properties, contacts, tasks and messages. Access goes through the user's own Omnicasa account, which is used to sign in.

The plugin has two kinds of parts. One is a connector, also called Omnicasa, which connects to mcp.omnicasa.com. The other is a set of three skills, each described by what it does and when it should be used. Their names are daily-briefing, listing-texts and omnicasa-basics.

Of the three, omnicasa-basics has the widest scope. It holds the house rules for working in Omnicasa with the omnicasa tools, and its stated trigger covers both reading and writing: it is meant to be used whenever a task reads or changes Omnicasa properties, contacts, agenda, tasks, documents or messages. That list matches the five kinds of data in the plugin's summary and adds a sixth, documents. A request that only looks up a contact therefore falls under omnicasa-basics just as much as one that edits a property or changes an agenda entry.